**Does every `Transport` in my code conflict with `anthropic` 1.x?**

*Someone listed `Transport` among the exports that changed. We have our own class with that name, plus a few imports from `anthropic._types`.*

Your own class is unaffected, because what counts is where the name is imported from. These exports were renamed or removed in `anthropic` Python SDK 1.x:

- `BetaBase64PDFBlockParam`
- `READ_MAX_BYTES`
- `ProxiesTypes` and `Transport`, when imported from `anthropic`
- `AsyncTransport` and `ProxiesDict`, when imported from `anthropic._types`

Check your `anthropic._types` imports for the last two names. Search for all six while upgrading from 0.x, and leave unrelated uses of the same name alone. With 1.x installed, `pyright` or `mypy` output is a good cross-check.